**Tired of approving every data pull**

Amara, an equity researcher, is filling a spreadsheet with market data through a FactSet MCP server in the Claude add-in in Excel. The add-in asks for approval before each call, and she notices a button labeled "Always allow FactSet tools".

Her firm manages Claude for Microsoft 365 from the Enterprise Admin Console. The add-in can't apply tool rules, and a server with any rule is removed from it, so the server she sees has no rule in force for her. Her approval is therefore the add-in's only check on a tool.

Selecting the "Always allow" button for a server stops the per-call questions. The choice covers all of that server's tools, including ones other than the tool that prompted the question. If Amara wants to review each call, she leaves the button alone and approves calls one at a time.